Five sample pull requests have just gone through the eval runner for a Claude code-review bot, and the terminal prints a healthy pass rate. The engineer is ready to launch all three hundred cases.

One check comes first in the claude-api skill's eval workflow (`/claude-api build-eval`). This first run is the pilot: the whole set when that is cheap, a handful of inputs when it isn't. Open `results.jsonl` and read the row the runner wrote, since the printed number says nothing about what was recorded. Confirm that `model`, `usage`, the trace file and every guardrail field the team chose are present and hold non-trivial values.

If `usage` is all zeros or the trace is absent, the same gap will repeat across all three hundred cases, and it usually can't be reconstructed after the full run. Keep fixing the runner until one row is complete.